The visibility chosen when a Claude project is created is not permanent. On a Team or Enterprise plan, the person who created the project can turn it from public to private, or from private to public, whenever they want. After opening the project and clicking the "Share" button beside its name, they look under General access. There, "Everyone at [your organization]" means public (where public projects are enabled) and "Only people invited" means private.